**Where is the deny reason recorded?**

Reading the error body more closely does not help when Anthropic rejects a Workload Identity Federation exchange for the Claude API with a bare `Authentication failed` message. That `401` `authentication_error` carries no explanation of its cause. To learn why an Okta token or other identity token was turned down, sign in to the Claude Console and open `platform.claude.com/keys/workload-identity?tab=history`, which is the authentication history page.